**Why Claude Code began asking for access to claude.ai plugins**

A request for access to one's claude.ai plugins became part of logging in to Claude Code on September 15, 2026. It was a deliberate change shipped in version 2.1.273, and it was added on top of whatever the login already asked for. The flow that gained this extra request was sign-in with a Claude account.